To find out whether a support issue has already been reported, four questions need answers before a ticket is created or routed. Do other tickets show similar error messages or descriptions? Does the same customer have an open ticket on this issue? Are there recent tickets in the same feature area? Does the report match a documented known issue? Searching by symptom, customer and product area, then checking known issues, is the duplicate detection process that Claude is told to follow in the ticket-triage skill of Anthropic's customer-support plugin.